Prosper Global, when choosing a model for triage in CARM (its Community Accountability Reporting Mechanism), started with questions about "data, responsibility and control" rather than speed, since that triage could touch safeguarding. It required a provider that would not train on its data, that kept inputs for as short a window as possible, and that could show real certifications. Nayid Orozco, AI Solutions and Delivery Manager, said Anthropic's commercial terms, along with ISO 27001, ISO 42001, and SOC 2 certifications, "are what let us even start the conversation."